Without the Anthropic PHP SDK in the picture, can Claude API spans still be tied to your application's OpenTelemetry trace? They can, provided the outgoing request carries the active span's trace context in its headers. Code that builds its own HTTP request, or uses a different client, adds that context itself while the span is active. The trace context propagator does the work through `TraceContextPropagator::getInstance()->inject($headers)`.

```php
use OpenTelemetry\API\Trace\Propagation\TraceContextPropagator;

// Run while your span is active, then send the request with $headers.
TraceContextPropagator::getInstance()->inject($headers);
```